**Triage for a new 400 error after changing the Claude API version**

When a payload that worked on `2023-06-01` starts returning 400, three questions narrow down the cause. Is one of the sampling parameters `temperature`, `top_p` or `top_k` still present? Does a `user` turn hold a `text` block with entries in its `citations` array? Has a `document` block been put straight into an `assistant` turn? Each of those is rejected whether the payload goes to `POST /v1/messages`, to token counting, or into a Message Batch, as long as the call or batch uses Claude API version `2026-10-21`.